# Agent Skills: what a skill is and how an agent loads it

An Agent Skill is a folder that contains a file named `SKILL.md`. The folder needs nothing else to work. A skill called `roll-dice`, which teaches an agent to roll dice with a random number generator, is a single `SKILL.md` file of under 20 lines. The file has two frontmatter fields, `name` and `description`, followed by a body of instructions.

Agent Skills are an open format. A skill is therefore not tied to the tool in which it was first written: the same skill works in any compatible agent, including VS Code with GitHub Copilot, Claude Code and OpenAI Codex.

An agent takes in a skill over three stages.

1. **Discovery.** At the start of a chat session, the agent scans the default skill directories. From each skill it reads the `name` and `description` and nothing more, which is just enough to know when that skill might be relevant.
2. **Activation.** When a user's request matches a skill's description, the agent loads the full `SKILL.md` body into context. A question about rolling dice is what brings in the body of `roll-dice`.
3. **Execution.** The agent follows the instructions in the body and adapts them to the request. For `roll-dice`, this means fitting the terminal command to the number of sides that the user asked for.

This staged process uses progressive disclosure. The agent knows a little about every skill from the beginning and reads the full instructions of a skill when a request matches it. As a result, it can access many skills without loading all their instructions up front.